We added a progress display that iterates over stream events, and now a tool-JSON parse error escapes our handler. Nothing else in our TypeScript changed. How come?

The error moved to a different `await`. The Claude TypeScript SDK materializes tool input at the `content_block_stop` event. If a tool with `eager_input_streaming: true` produced JSON that cannot be parsed at all, the error rejects whatever you are awaiting at that moment: the `for await` loop when you iterate events, otherwise `await stream.finalMessage()`. Put both in one `try`:

```typescript
try {
  for await (const event of stream) {
    // update progress
  }
  const message = await stream.finalMessage()
} catch (err) {
  // handle only the parse error; rethrow the rest
}
```

Rethrow typed API errors like `AuthenticationError`, and cap your retries.